# Briefing: Solve Intelligence and Claude

**The company.** Solve Intelligence is a medium-sized company in the legal industry, located in North America, that builds on the Claude Platform. Its AI covers every stage of a patent's life. That includes drafting the application, answering office actions during prosecution, charting claims in litigation and mapping portfolios against the competitive landscape.

**Who uses it.** Anthropic's case study on the company puts its users at more than 700 law firms and in-house teams, including thousands of patent attorneys.

**How the work is divided.** Claude handles much of the reading, searching, reasoning and drafting inside the product. The attorney makes every call, and the arrangement is meant to leave attorneys free to focus on judgment and clients.

**Reported results.** Customers report efficiency gains that average around 60% across patent workflows, and some report more than 90%. The figure depends on the workflow and on how each team uses the platform. Firms have spent the added capacity on higher matter volume, faster turnaround and more time with clients.

**Confidentiality.** The case study states that Solve Intelligence has never failed a security review. Firms trust it with confidential inventions on the strength of five measures:

- It guarantees no model training.
- It holds zero data retention agreements with its sub-processors.
- It encrypts data in transit and at rest.
- It is SOC 2 Type II certified.
- It runs independent penetration testing.